Planning a guide to coastal towns, a freelance travel writer needs information from several kinds of places: travel sites, map listings for restaurants, and social media posts about each town. She would rather have organized data than pages of copied text, and she asks whether a single service covers such different sources.

According to its listing in the Claude marketplace, Apify does. The listing says that users can get structured data from social media, e-commerce, search engines, maps, travel sites, or any other website. Three of those named categories match her project: travel sites, maps and social media. A site outside the five categories, such as a town's own tourism page, falls under the listing's closing phrase, "any other website."

She can add the Apify connector from claude.com/marketplace/plugins/apify-connector with the "Add to Claude" link.